Hotel guests chatting with a concierge bot sometimes see an answer freeze halfway, yet the C# backend's `catch` for `AnthropicPaymentRequiredException` logs nothing. The bot streams from the Claude API's `/v1/messages` endpoint and charges each hotel's own Claude organization through Claude Platform OAuth linked billing, which is in beta.

The handler is watching the wrong place. By the time a streamed reply is cut, the HTTP status `200` has already gone out, and the Anthropic SDK's class for a `402` doesn't catch an error that arrives inside the stream. The failure comes as an `error` event with these values:

```
error.type               = billing_error
error.details.error_code = linked_organization_billing_unavailable
```

Check for that event in the code that reads the stream. It usually means that the hotel's credit ran out, though a suspension can also cut a reply, so ask the hotel to buy credits or check its account.